Zoom Realtime Media Streams (RTMS) delivers audio in four formats: PCM (L16), G.711, G.722, and Opus. The `zoom-rtms` skill in the partner-built Zoom plugin for Claude gives transcription, voice analysis, and recording as use cases for this audio. RTMS is the data pipeline that passes live Zoom media to a developer's backend.